Whose name ends up in the token? The developer of an escape-room hint generator has an application container and a small token-fetching helper, and must write one identity into the access rule for the Claude API.

In the file-based setup for Idira Secure Workload Access (SWA) and Claude Workload Identity Federation, that helper is spiffe-helper. It gets a JWT-SVID, the short-lived token carrying a SPIFFE ID, and saves it for the Anthropic SDK. SWA identifies spiffe-helper itself, so the values in the SPIFFE ID template must describe where spiffe-helper runs.

In Kubernetes, these values are the pod's namespace and its Kubernetes service account. They fill the last parts of the default template, `spiffe://<trust-domain>/<node-group>/ns/<namespace>/sa/<service-account>`.

The result can be verified later. Once the workload's environment variables are set, the developer can check the claims to confirm the ID.